Two things can explain a missing sign-up prompt when a connector is added in Claude from its listing or a chat suggestion. The developer may not have asked Anthropic to turn the prompt on, so it is still off for that listing. The person may also be among those who never see it, such as Claude mobile app users or Claude Enterprise organization members. The prompt is the **Continue with Claude** dialog box in signing in with Claude (beta).